Kwame configured his company's Claude Code policy so that several managed sources combine, yet a few workstations act as if some of those sources are ignored. He wants to know which combining rule each machine actually read.

Claude Code v2.1.274 or later reports this in the `claude_code.managed_settings_resolved` OpenTelemetry event. The attribute `managed_settings.source_behavior` holds the value of the `managedSourcesBehavior` setting that Claude Code read, either `"first-wins"` or `"merge"`. Kwame filters for machines reporting `"first-wins"` where he expected `"merge"`.

That result has two possible explanations. A source may set the key to `"first-wins"`, or no source may set it at all, since Claude Code reports `"first-wins"` in that case too. The neighboring `managed_settings.sources` attribute won't settle the question alone, because it also lists sources whose keys don't take effect under `first-wins`.